Consider an agent on Claude Managed Agents that consults a style guide maintained by one team and also keeps notes on each user's preferences. The guide and the notes have different owners and change on different schedules, and the agent should edit only the notes. Splitting them solves this: the guide goes in one collection attached as `"read_only"`, and the notes go in another attached as `"read_write"`. Both collections are memory stores (public beta, text documents that persist across sessions), and up to 8 can be listed in a session's `resources[]` at creation.